Five kinds of automation are off limits to Anthropic staff when they would push to the public playground repository or open pull requests against it: CI jobs, bots, webhooks, hooks and scheduled tasks. Publishing there is manual, with a maintainer reviewing the full diff and pushing by hand. The rule against adding such automation is written in the CONTRIBUTING.md file of anthropics/claude-code-playground.